**An internal hostname still needs TLS**

A print shop's order-routing tool runs its self-hosted Claude Managed Agents server on a machine in the back office. The developer gave it a friendly internal hostname and left it on plain HTTP, figuring certificates could wait. Browser sign-in doesn't work at that name.

The server's console, the webpage at its API address, allows sign-in over plain HTTP only at `localhost` or `127.0.0.1`. An internal hostname is neither of those, so the console has to be served over HTTPS.

The fix is a proxy that terminates TLS, placed in front of port 8400. The resulting HTTPS address then goes into the identity provider, on the application registered for the terminal login: as a second redirect URI with a trailing slash, such as `https://cma.example.com/`, and as an allowed CORS origin, `https://cma.example.com`.